The uploads folder of a Cowork session began receiving pasted and attached images in Claude Desktop v1.25927.0 (2026-08-04). Both ways of adding a picture are covered: pasting it in and attaching it. Because the image is placed in that folder, Claude can open the actual file and edit it during the Cowork session.